# Design Note: Expense Approval Service on the Claude Agent SDK

**Context.** Our Python expense agent is moving from the OpenAI Agents SDK to the Claude Agent SDK. This note records where the responsibilities around the agent will live.

**Inherited capabilities.** Because the Claude Agent SDK runs on the runtime that Claude Code uses, we receive automatic prompt caching, a layered permission system for gating what the agent touches, and the built-in Read, Edit, Bash and Grep tools. We will use its direct event-stream access to show progress, and the same access permits mid-run interception.

**Guardrails.** The old agent registered an `@input_guardrail` that rejected submissions lacking a dollar amount. It becomes ordinary application code that our run function calls before the loop, returning early on failure:

```python
import re

def has_dollar_amount(user_input: str) -> bool:
    return bool(re.search(r"\$\d+", user_input))
```

A `UserPromptSubmit` hook is the alternative for input checks, but we prefer the check in our run function over one registered on the options object. Any `@output_guardrail` likewise becomes a plain function that examines `ResultMessage.result`.

**Conversation state.** Multi-turn chats used client-managed Sessions, and they will now reuse a single `ClaudeSDKClient`. Conversations identified by the server-managed `conversation_id` will move to `resume=session_id`, which is backed by disk.

**Tracing.** We give up the OpenAI Agents SDK's built-in tracing dashboard. The Claude Agent SDK is OpenTelemetry-native, so its export will feed our existing Grafana setup. Datadog and Honeycomb are other stacks that it plugs into.